A two-person team building a subtitle editor bot in TypeScript has a week to get Claude pressing buttons in a desktop program, and they are debating how much plumbing to write themselves.

For the computer use toolset on Claude Platform, `computer_toolset_20260801`, they don't have to begin from raw tool calls. The toolset gives Claude screenshot, mouse and keyboard control of a desktop. The Python and TypeScript SDKs each have a computer toolset class for it, and the suggested starting points are that class or a partner's integration. The class is in beta, which the team should weigh when planning.

The alternative is handling the tool calls directly. In that case the application declares `{"type": "computer_toolset_20260801"}` in `tools`, runs each `tool_use` block that carries `"toolset_name": "computer"`, and returns one `tool_result` block per call.